Before promising her advisor a full reanalysis of a public expression study, a graduate student wants to know whether the original reads were ever deposited. A GEO entry does not guarantee that, because some GEO datasets hold only processed data and no raw sequencing reads.

The nextflow-development skill in the bio-research plugin (anthropics/knowledge-work-plugins repository) offers a check through the `info` command of its `sra_geo_fetch.py` script. She replaces the placeholder with the study's GEO accession:

```bash
python scripts/sra_geo_fetch.py info <GEO_ID>
```

She then looks at the run count. According to the skill's GEO/SRA reference, an output of "Runs: 0" means the dataset may not have raw data in SRA. The result matters for her plan because the skill's workflow downloads FASTQ files and builds a samplesheet from them for an nf-core pipeline, and those steps start from raw reads.